**The user profile says `unrestricted`, yet a request for that customer got refused. Isn't that a contradiction?**

It isn't. On Claude Platform, an `enforcement_status` of `unrestricted` means that the user profile shows no open enforcement action (a restriction or ban from Anthropic). It doesn't guarantee that every request will be served. Anthropic can refuse a request carrying the profile's ID for a reason that `enforcement_status` and `enforcement_actions` don't show.

When you ask Anthropic about the refusal, include two identifiers: the request ID of the refused request, and the user profile's ID, which starts with `uprof_`.